**Worked example: mapping a project onto "Claude with Google Cloud's Vertex AI"**

A developer named Priya plans an assistant that answers questions about a library of product manuals. She lists what she needs to learn and matches each item to a module of the Claude Academy course "Claude with Google Cloud's Vertex AI".

Her first item is retrieval over the manuals. The "Retrieval Augmented Generation" (RAG) module fits, so she notes its lessons on text chunking strategies and text embeddings, followed by the full RAG flow and its implementation. She marks the later lessons as well: BM25 lexical search, a multi-index RAG pipeline, reranking results and contextual retrieval.

Next on her list are citations and the pictures in the manuals. "Features of Claude" has one lesson on citations and one on image support. The same module teaches extended thinking and prompt caching, with separate lessons on the rules of prompt caching and on prompt caching in action, and Priya adds those too.

Her last item is tool use. In "Tool use with Claude" she finds tool functions, tool schemas, handling message blocks and sending tool results, and after them multi-turn conversations with tools and using multiple tools. The module ends its lessons with the batch tool, tools for structured data, the text edit tool and the web search tool.

Because the course lists tool use first, RAG second and features third among these modules, Priya reorders her notes to match.